The estate-and-tax-brief skill, part of Anthropic's Claude for Financial Advisors plugin, prepares a meeting-ready brief that compares a household's estate plan with how its accounts are actually titled. Once the brief is written to a file, the skill instructs Claude to end the chat reply with three items and to ask all three. The first is two to four directions to go deeper, named plainly. The second is the format question, whether the advisor wants the brief converted to .docx or .pdf. The third is the set of questions owed to the advisor about sources that were missing.